A site reliability engineer worries about libraries that break when a server starts returning something new. Reviewing a pull request to the Anthropic SDK for Ruby, he finds a helper that handles every value it currently knows and raises an error on anything else. He asks whether that counts as a real finding when nothing fails today.

It does. `REVIEW.md` in anthropics/anthropic-sdk-ruby tells reviewers to report as Important "code that fails on an enum member, union variant or field this version does not know". An enum member is one value from a fixed set, and a union variant is one of several shapes a value may take. The test is what happens when the current SDK version meets one it has never seen. Because the helper raises on such a value, he reports it as Important.